The prompt behind a birdwatching app's trip-report feature has grown long, so a developer proposes moving the instructions and two helper scripts into a folder uploaded for Claude. The design note has a line for how stored data changes, and the draft says "no change" because the company has a zero-retention arrangement with Anthropic.

That line needs correcting. Uploaded folders of instructions, scripts, and resources are Agent Skills, which suit the job, and they run through the code execution tool in the Messages API. Agent Skills are not covered by Zero Data Retention (ZDR) arrangements. Two kinds of data are affected: Skill definitions, meaning what the team uploads, and execution data from running them. Both are retained according to Anthropic's standard data retention policy.

The note should state that the trip-report Skill and its execution data fall under the standard policy, whatever ZDR arrangement the company has.